An operations manager looks after the crypto books of three related companies. He wants Claude to edit records for one, only view records for another, and have no access to the third. He also wants to be able to cut access later.

The Breezing connector, which links Claude to the crypto accounting software Breezing, handles this through its key. Access uses a Breezing API key that he creates in company settings. The key is scoped to the companies he chooses, with read or write permission set per company. He can give write permission for the first company, give read permission for the second, and leave the third out of the scope. According to the Breezing listing in the Claude marketplace, he can revoke the key at any time.